An operations lead at a staffing firm has been asked to write a short internal note for colleagues on what Claude gains once it is connected to the firm's customer database. He needs the exact names of the actions that become available.

The firm uses Lightfield, a CRM (customer relationship management system), and the Lightfield plugin in the Claude marketplace lists five tools:

- `get_current_user`
- `get_lightfield_api_details`
- `read_from_lightfield`
- `search_lightfield_api_docs`
- `write_to_lightfield`

He copies these five names into his note. Alongside them he records what the Lightfield listing says the plugin is for: searching, creating and updating accounts, contacts, opportunities, notes, tasks and lists through natural language, so that colleagues can manage the CRM directly from Claude.